**I ran `/claude-api managed-agents-secure` in Claude Code, so my agent is locked down now, correct?**

Not yet. The `managed-agents-secure` command, part of the Claude API skill bundled with Claude Code, is read-only. After it finishes, your Claude Managed Agents (beta) agent, its environments, and its vaults are configured exactly as they were before.

What you get is a report with two kinds of content. One is a list of the settings that should change, each paired with the value Anthropic recommends. The other is a set of questions that only you can answer. Applying the recommended values and answering those questions remains your job.